The engineer behind a bike-share rebalancing agent has sketched a money-saving redesign: a second Claude model that plans, with cheaper ones doing the legwork. It would take weeks, and the agent still pays full input price for its repeated instructions and tool definitions.

Simpler steps come first on the Claude Platform. For any workload on any model, turning on prompt caching and trimming unneeded tokens are both free. Prompt caching bills the repeated start of a request at the cache-read rate, which differs by model, in place of the input price. It should be switched on before any other lever, and in Anthropic's internal, directional measurements it was usually the largest one.

Multimodel designs are narrower. An advisor fits a lower-cost model that stalls only on hard decisions, and an orchestrator fits work that exceeds one context window. The redesign can wait until caching and trimming are measured.